**Decision guide: where to take a working search agent next**

You have the single-agent search loop from the Claude Cookbook notebook "Reproduce Claude's agentic search benchmark scores in the Messages API" (June 25, 2026; Python 3.11+, `anthropic >= 0.111.0`) running on its three demo questions. The next step depends on your goal.

**You want to check Claude's published scores yourself.** Run the notebook's configuration over the complete sets, DeepSearchQA-900 and BrowseComp-1266. According to the notebook, doing so reproduces the model-card scores. A full 900-question run costs a few hundred dollars.

**You want the full run to finish sooner.** Parallelize with threads. `sample()` is the function that runs the agent on one problem, and the Anthropic Python client can be shared between threads safely.

```python
from concurrent.futures import ThreadPoolExecutor

with ThreadPoolExecutor(max_workers=50) as pool:
    results = list(pool.map(sample, [q["problem"] for q in questions]))
```

Expect about 2 hours for DeepSearchQA-900 at concurrency 50. The SDK retries 429 and 529 errors on its own. Wrap each `sample()` call in try/except so that one refusal scores zero instead of aborting the run. Server-tool rate limits are separate from model token limits and raise no API error; if the tools are throttled, lower the concurrency.

**You want higher accuracy or lower latency than one agent gives.** Turn to the Async Multi-Agent Orchestration cookbook, which shows how a team of N agents can exceed this loop's accuracy at lower latency.

**You want to measure your own deep-research task.** Supply three things: a dataset of `[{problem, answer, answer_type}]` rows, a few config lines and a grader function. The agent loop needs no edits.